Picking up a Claude turn where it paused, instead of starting over, is possible whether or not the response was streamed. A paused response keeps its finished blocks in `content` and, when resuming is possible, supplies a token. A paused stream places that token in its `message_delta` event and marks an unfinished block with `incomplete` set to `true`. The capability is Resumable Messages, a beta that each request enables, with the header `resumption-2026-10-08`. It works with models such as `claude-sonnet-5` and `claude-haiku-5-5`, and Amazon Bedrock excludes AWS GovCloud.